**The empty-content system message for effort**

This Claude API message, placed in `messages`, changes effort mid-conversation:

```json
{"role": "system", "content": [], "output_config": {"effort": ...}}
```

Its `content` array is empty, and `output_config` carries the new effort. It replaces a top-level `effort` change, which would invalidate the messages tier of the prompt cache. The feature is in beta behind the `mid-conversation-output-config-2026-07-01` header. Supported models are Claude Opus 5, 5.5 and 5.6, Claude Sonnet 5.5 and 5.6, Claude Fable 5.1 and 5.2, Claude Mythos 5.1 and 5.2, and Claude Haiku 5.5, the last with thinking on only.